A change ticket landed on Devraj's desk: open the network perimeter so that Claude can swap its token for Google credentials. As the platform team's reviewer, he wanted to know what to inspect before approving.

Two checks come first for a Claude Tag Google Cloud identity connection. The VPC Service Controls ingress rule for the token exchange (`sts.googleapis.com`) must allow any identity, so once it exists, anyone can send a token to any workload identity pool in that project, and only each pool's provider decides what gets accepted. Before adding the rule, Devraj should:

1. Confirm that Claude's workload identity provider has its attribute condition, the setting that decides which tokens to accept.
2. Confirm that every other provider in the same project accepts only tokens the team trusts.

With both confirmed, he can add the rule. A perimeter change can take up to 30 minutes to take effect.